Async tools in Claude Managed Agents (beta) change what a session accepts at `stop_reason: requires_action`, the state in which it is waiting on the client. Ordinarily that state takes only settle events and answers a steering `user.message` with a 400. With async tools, the steering message, sent to nudge an outcome (a rubric-graded goal) in progress, is usually accepted. The word "usually" applies: acceptance is not guaranteed.